**Q: Just finished the GitHub setup for Claude Tag. What's the quickest way to confirm it works?**

Start with the link itself. Open `claude.ai/admin-settings/source-control` (**Organization settings > Git providers**) and confirm that your GitHub organization shows **Connected** in the **GitHub** section. That status means the account is linked to your Claude organization.

The link alone doesn't show that a repository reaches a channel, since repositories are granted separately in Claude Tag admin settings. For the end-to-end check, open a draft pull request from a test channel. Name the repository in the first message of the thread, and use one granted at **Read and write**, because Claude can't open pull requests from a channel on a **Read-only** repository.